`beta:worker` in the `ant` CLI has two commands, and both serve a `self_hosted` environment of Claude Managed Agents (beta):

```bash
ant beta:worker poll
ant beta:worker run
```

The `poll` command claims work items from the environment's queue and, unless you give it an `--on-work` script, runs each session in process. The `run` command takes one session that has already been claimed, handles it, and exits.